**Opening a thread in the Overview pane**

The Overview pane of a Claude Code project displays a thread when you click it in the project conversation or click its row in the **Threads** tab. A thread is the session Claude started for one task. Once it's open, you can read Claude's messages, steer the work through the thread's own message box, and answer a permission prompt the thread is waiting on. **Stop** interrupts the thread, and it takes the place of the send button while the thread is working. Projects are in public beta on Pro, Max, Ultra, Team, and Enterprise plans.